**Q: I've written plenty of prompts and usually jump straight to the rules. Why does Anthropic's frontend prompt open by describing the problem instead?**

Anthropic's authors said they had found that giving the model this kind of high-level context is a helpful tactic for calibrating outputs. Their `<frontend_aesthetics>` prompt, from the November 12, 2025 article "Improving frontend design through Skills," therefore begins with general context on the problem being solved and only afterward gives targeted advice on typography, color and theme, motion, and backgrounds. Its opening tells Claude about its own tendency:

```
You tend to converge toward generic, "on distribution" outputs.
```

It goes on to say that in frontend design this creates what users call the "AI slop" aesthetic.